**Q: I've never built anything on Zoom's platform before. I want to use the Zoom MCP server through the Zoom plugin for Claude, so where do I even go to create the app?**

Start at marketplace.zoom.us. The OAuth setup guide of the partner-built Zoom plugin (in Anthropic's knowledge-work-plugins repository) gives five steps:

1. On marketplace.zoom.us, choose **Develop**, then **Build App**.
2. Create a **General app**.
3. Configure it for **user-level OAuth**, the per-user path in which each person authorizes with their own Zoom account.
4. Set a redirect URL for your client or local test environment. The authorization code arrives at this address after approval.
5. Note the client ID and client secret.

You use the client ID in the authorization URL, and both values when exchanging the code for tokens.